**Moving a model lookup to AWS credentials**

An energy company reaches Claude through Claude Platform on AWS. Its platform engineer, Sipho, has a snippet from a previous job that looks up a model at `api.anthropic.com` with a bearer token, and he needs the version that uses his AWS credentials.

On Claude Platform on AWS, the Get a Model request (`GET /v1/models/{model_id}` in the Models API) goes to a regional host, is signed with AWS SigV4 and sends a workspace ID header:

```bash
curl https://aws-external-anthropic.$AWS_REGION.api.aws/v1/models/$MODEL_ID \
    -H 'anthropic-version: 2026-10-21' \
    --aws-sigv4 "aws:amz:$AWS_REGION:aws-external-anthropic" \
    --user "$AWS_ACCESS_KEY_ID:$AWS_SECRET_ACCESS_KEY" \
    -H "x-amz-security-token: $AWS_SESSION_TOKEN" \
    -H "anthropic-workspace-id: $ANTHROPIC_AWS_WORKSPACE_ID"
```

The region appears twice, in the host and in the `--aws-sigv4` value. The access key pair goes in `--user`, the session token in `x-amz-security-token` and the workspace ID in `anthropic-workspace-id`. `$MODEL_ID` is a model identifier or alias.